**Decision Guide: Which Cowork Memory Skill Fits the Request?**

Cowork Memory is a Claude marketplace plugin that keeps memory across Cowork sessions. Its listing ties most skills to example phrases that a user might say. This guide covers four of those skills and sorts them by what the user wants.

**Does the user want work carried out?** The skill is do. The listing calls it "the memory-aware task runner", and it executes a task with memory supplying the context. Phrases that signal it include "do X", "build this", "continue working on" and "pick up where we left off".

**Does the user want the work laid out first?** That calls for make-plan. It draws on memory context from past sessions to create a work plan. Signals include "make a plan", "plan this out" and "give me a roadmap".

**Is the user asking for a reason or an approach?** Here knowledge-agent applies. Accumulated project memory serves as its knowledge base when it answers questions such as "why did we choose X", "what's our approach to Y" or "what do we know about Z".

**Is the user checking whether something was recorded?** Then mem-search is the match. It looks through persistent memory with either keyword search or semantic (TF-IDF) search, for questions such as "do we have any notes on X" and "did we decide anything about Z".

A quick test separates the two pairs. Both do and make-plan concern the work itself, one by executing a task and the other by planning it. Both knowledge-agent and mem-search respond to questions about what memory already holds.